A signature image can reach a PDF in Anthropic's PDF Viewer plugin in more than one way. The user may drag the file and drop it straight onto the viewer. An image annotation may instead reference the picture by a local file path, such as `/path/to/signature.png`, or by an HTTPS URL, while data: URIs are not accepted. The annotation field that holds this path or URL is `imageUrl`, as the tips for the `/pdf-viewer:sign` command explain.